**Q: I want my Claude Code plugin to run a local filesystem MCP server from npm. Is there a sample config I could start from?**

There is one in the mcp-integration skill of Anthropic's plugin-dev toolkit. Its example for stdio servers, meaning Model Context Protocol (MCP) servers that run as local child processes, configures a server named `filesystem`:

```json
{
  "filesystem": {
    "command": "npx",
    "args": ["-y", "@modelcontextprotocol/server-filesystem", "/allowed/path"],
    "env": {
      "LOG_LEVEL": "debug"
    }
  }
}
```

The `command` is `npx`, and `args` passes `-y`, the package name `@modelcontextprotocol/server-filesystem` and a path. That last value, `/allowed/path`, is a placeholder to replace with your own path. The `env` block sets `LOG_LEVEL` to `debug`.